**My understanding is that some rules in the claude-cookbooks sample Northwind Media policy can't be decided from the text of a post alone. Correct?**

Yes. The sample Northwind Media policy in the content moderation recipe of Anthropic's claude-cookbooks repository has clauses where context affects the outcome along with the content. Clause 1.2 reads: "Profanity is removed in news comments; in forums it is flagged for moderator review instead." The same profane sentence therefore gets a different result depending on where it was posted. Clause 3.2 turns on who is posting: "Links posted by new accounts are flagged for review before publication." Applying the first clause requires knowing whether the content is a news comment or a forum post, and applying the second requires knowing whether the account is new.